**Which Claude Enterprise organizations can't run file checks in Inference hooks? I'm listing prerequisites for our rollout guide.**

Two groups are excluded: organizations on a HIPAA-ready Enterprise plan and a few other organization types. Inference hooks hold what you choose to check until your AI security server returns an allow or deny verdict, and file checks (beta) extend that to uploads. For the excluded organizations, the file settings don't appear on the Inference hooks settings page. They also can't turn off **Check prompts and tool calls**, the switch that sends each prompt to the server.

Add a warning about plan changes to your guide. An organization that already runs file checks and moves to the HIPAA-ready Enterprise plan loses those checks, and the settings page displays no notice about it.